# Design note: organization controls and Claude Code model selection

This note describes how administrator and host controls interact with user-level model choices in Claude Code.

**Host versus managed settings.** Some platforms embed Claude Code and set `CLAUDE_CODE_PROVIDER_MANAGED_BY_HOST`. On those platforms the host's model configuration outranks managed model settings. The managed `availableModels` allowlist, which limits the models users can select, is treated differently: it remains enforced until the host supplies its own allowlist.

**The Default option.** A user's `ANTHROPIC_DEFAULT_MODEL` variable (Claude Code v2.1.236 or later) determines what Default resolves to, except when an organization default model applies. When the variable is in charge, the Default row of the `/model` picker reads "Set by ANTHROPIC_DEFAULT_MODEL".

Organization policy can neutralize the variable. Claude Code resolves Default as if it were unset when:

- `enforceAvailableModels` is on
- the organization's model restrictions exclude the named model
- the account doesn't have access to the model
- the value is `default`, `inherit`, `opusplan`, or `haiku`

A value of `opus` or `sonnet` gets softer handling. If the organization excludes version 5.6 of that model, Claude Code can fall to the newest version still allowed.

**Resumed sessions.** Removing a model from the allowlist reaches old sessions as well. A session resumed with `claude --resume` or `--continue` drops its saved model and follows the model priority order when `availableModels` excludes that model or the model has been retired. The same happens when an alias variable such as `ANTHROPIC_DEFAULT_OPUS_MODEL` is set, when `ANTHROPIC_DEFAULT_MODEL` applies, and on providers that use their own deployment IDs instead of Anthropic model IDs: Amazon Bedrock, Google Cloud's Agent Platform, and Microsoft Foundry.